# Comparison: routing, tool use and multi-document agents with LlamaIndex and Claude

The folder `third_party/LlamaIndex` in the GitHub repository `anthropics/claude-cookbooks` is titled "LlamaIndex <> Claude Cookbooks". It supplies cookbooks for building LLM applications using Anthropic and LlamaIndex, six in total: basic RAG (retrieval-augmented generation), router query engine, sub-question query engine, ReAct agent, multi-document agents and multi-modal. Three of the six are set side by side here.

| Notebook | Position in the list | LlamaIndex class in its description | Purpose |
|---|---|---|---|
| `Router_Query_Engine.ipynb` | 2 | `RouterQueryEngine` | Routing user queries to different indices |
| `ReAct_Agent.ipynb` | 4 | `ReActAgent` | Using Tools and QueryEngine Tools |
| `Multi_Document_Agents.ipynb` | 5 | None named | Building an efficient RAG pipeline for a large number of documents |

Two of these notebooks have an agent in their file name, yet their purposes are distinct. `ReAct_Agent.ipynb` centers on one class, `ReActAgent`, and shows it working with two things: Tools and QueryEngine Tools. `Multi_Document_Agents.ipynb` is about scale, and a developer with many documents would read it for help in making a RAG pipeline efficient over them.

`Router_Query_Engine.ipynb` is named after a query engine. A developer whose application has more than one index would consult it to see `RouterQueryEngine` direct user queries among those indices.